Someone who runs a project on Supabase and wants to handle its databases, authentication and storage from inside Claude can find a connector for that job in the Claude marketplace. It is listed under the name Supabase, and its stated purpose is managing Supabase projects directly through Claude.